Kofi, a backend developer, tries to register his service so Claude can call it from Slack. He enters a URL with `:8443/api/` on the end, then an IP address, and neither is accepted.

A gateway address in Claude Tag's Federated agent access is an HTTPS host name only, with no path, port, query, or trailing slash. The host name needs a domain, like `gateway.example.com`, uses only letters, numbers, hyphens, and dots, and has at most 253 characters (current behavior, may change).

The console rejects an IP address, a private-network name, an Anthropic-owned host, or a host cloud providers use for token exchange, and it names the reason. The connection check, which tests the gateway, also refuses a host name that resolves to a private address. Kofi needs a bare HTTPS host name that doesn't resolve to a private address.